When a model on the Claude API writes a long input for a tool that the developer defined, the user may be left waiting until the input is complete. An application can instead display the input as it is being written, so progress is visible earlier. The feature that allows this on user-defined tools is eager input streaming, covered in Anthropic's documentation under the name fine-grained tool streaming.